**Go developer here. Our JSON logs show `"type": "unavailable"` under `stop_details`. What is Claude telling me, and what's the field called in the SDK?**

The response stopped without a resumption token, the value that the Resumable Messages beta (header `resumption-2026-10-08`) uses to continue a turn. A stop at `max_tokens`, `server_timeout` or `pause_turn` that has no token carries a `resumption` field of type `unavailable` in `stop_details`, as in this excerpt:

```json
{
  "stop_details": {
    "resumption": { "type": "unavailable" }
  }
}
```

In the Go SDK, look for `Resumption` in `StopDetails`. The C# SDK uses those same two names. The Java and PHP SDKs call the outer field `stopDetails` and keep `resumption` for the inner one.